`error.details.error_code` and `error.type` are the two fields that identify an error delivered partway through a streaming call to the Claude Messages API (`POST /v1/messages`). Use `error.details.error_code` if the error has one, and `error.type` if it does not. Such an error carries no HTTP status of its own, since the response status is already 200 once the stream has started. The endpoint's listed error codes and their statuses apply when the API rejects the request before streaming begins.